An empty EFS entry on a user profile, seen as `null`, as `None` in Python and Rust, as `nil` in Ruby or as `Optional.empty()` in Java, indicates a customer with no Enterprise Frontier Safeguards (EFS) status. An undecided customer shows `pending`, which calls for a later check and for holding their requests back from the workspace with EFS on. An approved customer shows `active`, though the platform still waits for both `storage` and `human_review_exemption` to be `active`. The entry is `programs.efs`, and the decision is in `programs.efs.status`.